`requires_action` is the stop reason that tells a Go client its Claude Managed Agents session is idle because it is waiting on the developer's code. It appears in `event.StopReason.Type` on `anthropic.BetaManagedAgentsSessionStatusIdleEvent` in the Anthropic Go SDK (beta namespace). When this value is present the loop keeps streaming; for any other stop reason on an idle event, the loop exits.

```go
events:
for stream.Next() {
    switch event := stream.Current().AsAny().(type) {
    case anthropic.BetaManagedAgentsSessionStatusIdleEvent:
        if event.StopReason.Type != "requires_action" {
            break events
        }
    }
}
```